**Evidence text that stays off the output token count**

A help-center bot may want the supporting passage shown under every answer. Search result citations in the Claude Messages API already return that passage, and it is excluded from output tokens. The returned string consists of the cited text blocks of your `search_result` block, from `start_block_index` up to but not including `end_block_index`, joined together in full. You read it from the `cited_text` field of each `search_result_location` citation.